An IT administrator at a logistics firm learns that colleagues have started using Claude inside their spreadsheets, documents, slide decks, and email. She already reviews the company's Claude settings and wants to check the security controls for these Office apps in the same place, without hunting through separate screens.

Anthropic announced on December 16, 2026, in the Claude changelog, that the security center in Claude Enterprise now covers Claude for Microsoft 365. Claude Enterprise admins can review the security controls for Claude in Excel, Word, PowerPoint, and Outlook there, alongside their organization's other Claude settings. The change applies to Enterprise accounts.

She opens Organization settings > Security posture and finds the Claude for Microsoft 365 controls listed with the rest of her company's Claude settings.